Server-to-Server (S2S) OAuth has three advantages and one caveat in the OAuth guide of the Zoom plugin, a partner-built Claude plugin in anthropics/knowledge-work-plugins. The guide calls it simple because there are no redirect URIs and no user interaction, secure because credentials are stored server-side only, and account-wide because a single token covers all account operations. The caveat is that the flow provides no refresh token.